**Getting from a Python function to a schema without writing it all by hand**

Sample data can do most of the work of describing a function's arguments to Claude on Amazon Bedrock. The developer begins with a Python dictionary that gives every keyword argument a sample value, then rewrites that dictionary as JSON. An online converter reads the JSON and generates a schema from it. Last, the developer adds a description to each property. These four steps work for any tool function, and their result is the tool's JSON schema.